**Reference: Tools in the Yardi Matrix Plugin for Claude**

The Yardi Matrix plugin in the Claude marketplace lists 24 tools by name. They are sorted below into five groups, with each identifier spelled and capitalized as the listing gives it.

*Data and query tools (5)*
- `get_dataset_summary`
- `validate_data_quality`
- `get_schema_info`
- `get_query_guidance`
- `search_data_types`

*Property tools (6)*
- `get_property_ids`
- `search_properties`
- `search_by_owner`
- `fetch_property_unit_mix`
- `fetch_property_demographics`
- `fetch_financial_forecast`

*Risk and loan tools (3)*
- `find_distressed_assets`
- `calculate_risk_scores`
- `loan_maturity_analysis`

*Market and portfolio tools (5)*
- `market_analysis`
- `portfolio_market_comparison`
- `best_demonstrated_practice`
- `Portfolio_Performance_Benchmark_Comparison`
- `Rent_Growth_Submarket_Comparison`

*Tools with the "Role_1" prefix (5)*
- `Role_1_Distressed_Asset`
- `Role_1_GSE_Loan_Watch`
- `Role_1_Late_Cycle_Construction`
- `Role_1_Low_DSCR_Identifier`
- `Role_1_Maturing_Loans_Next_2yr`

Two naming styles appear in the Yardi Matrix tool list. Seventeen names are entirely lowercase with underscores, including every data and query tool, every property tool and every risk and loan tool. The other seven use capitalized words: the two comparison tools at the end of the market and portfolio group, and all five tools that begin with "Role_1". The property group is the largest, with six tools, and three of those six start with `fetch_`. The risk and loan group is the smallest, with three.